So that trained people can interpret an AI system's outputs and override them when necessary, a high-risk system needs human oversight designed into its architecture. It also needs a level of robustness, accuracy and cybersecurity suited to its high-risk status, and monitoring once it has been deployed. Anthropic's Enterprise AI Transformation Guide for Life Sciences gives these as requirements triggered by the "high-risk" classification of the EU AI Act.